School lunch orders have to be typed into a vendor's desktop portal, so a developer wrote an agent that drives the mouse and keyboard, with backup models listed in each request. Trying Claude Haiku 5.5 on Google Cloud produced 400 errors from two separate fields.

The backup list is the `fallbacks` field. Claude Haiku 5.5 has no server-side fallback, so a request with a `fallbacks` list returns a 400, and the list has to be removed.

The second cause sits in `tools`. On the Claude API and on Google Cloud, Claude Haiku 5.5 rejects an entry of type `computer_20250124` with a 400. The type to send is `computer_toolset_20260801`:

```json
{
  "tools": [{"type": "computer_toolset_20260801"}]
}
```

Both fields need fixing, since either one alone is enough to make the request fail.